`any` and `tool`, the `tool_choice` types that force a tool call, are accepted by Claude Fable 5 and rejected by `claude-fable-5-2` with a 400 `invalid_request_error`. The token counting endpoint rejects them for this model as well. Two types remain usable on Claude Fable 5.2: `auto`, and `none` for a turn on which tools must not be called. The `tool_choice` value for such a turn is:

```json
{"type": "none"}
```